GraphQL schemas, queries, mutations and code block validation each have a tool named after them in a Claude marketplace plugin for online stores. The tools are `graphql_schema`, `graphql_query`, `graphql_mutation` and `validate_graphql_codeblocks`, respectively. Together they form the four GraphQL tools of the Shopify plugin for Claude, which is listed for building, managing and analyzing a Shopify store.